**Channel only**, a value of Claude Tag's **How should Claude work in channels with guests** setting, doesn't limit Claude at all times. Claude decides which access applies at the moment a conversation starts. If the Slack channel has no guest then, the new conversation gets the same access it would have under **Full access**, the value that gives Claude everything the scope provides. The reduced, channel-only access is for channels with a guest present, on scopes where the **New** Claude Tag version answers.